**`applyDocumentTheme`, `applyHostStyleVariables` and `applyHostFonts`**

These three helpers from the `@modelcontextprotocol/ext-apps` SDK do the DOM work of theming an MCP App with the `hostContext` that Claude sends.

- `applyDocumentTheme(theme)` sets `<html data-theme>` and the root `color-scheme`, so `[data-theme="dark"]` selectors and `light-dark()` values resolve correctly.
- `applyHostStyleVariables(variables)` writes every entry in `styles.variables` onto `:root` as a CSS custom property.
- `applyHostFonts(fontCss)` injects the host's `@font-face` rules once.